One-tenth of the input price is the rule that a real-estate chatbot's developer keeps in his head for text reused from an earlier request. He applies it while comparing models for a relaunch, and his estimates for the newer ones come out too high.

The price of a prompt caching read (reusing prompt content already stored in the cache) is a percentage of the base input price, and that percentage depends on the Claude model:

- **2.5%:** Claude Fable 5.2, Claude Mythos 5.2, Claude Fable 5.1, Claude Mythos 5.1
- **5%:** Claude Opus 5.6, Claude Opus 5.5, Claude Sonnet 5.6, Claude Sonnet 5.5
- **10%:** models outside those exceptions, such as Claude Opus 4.8

His rule holds for Claude Opus 4.8: 10% of $5 is $0.50 per million tokens. For Claude Opus 5.6, the right sum is 5% of $4, or $0.20 per million tokens.